**Q: A teammate told me the Azure CLI is mandatory for Claude in Microsoft Foundry. I'd prefer not to install yet another tool. Do I have to?**

It isn't a general requirement; the Azure CLI is an optional prerequisite. Its use here is getting tokens for Microsoft Entra ID authentication, which this command does:

```bash
az account get-access-token
```

The required items are an active Azure subscription, access to the Foundry portal, and an Azure role-based access control role such as Foundry User or Cognitive Services User on your Foundry resource. Your teammate may be thinking of the Ruby SDK: Anthropic's documented Entra ID token provider for Ruby gets its tokens from the Azure CLI, so that provider needs the CLI installed.